A public link shares a view-only snapshot of a Claude chat with anyone who has the link, but the snapshot leaves one thing out: files that the user attached to the chat. Viewers can read the conversation as it stood when it was shared, without the attachments. Public links are offered on the Free, Pro, Max, and Ultra plans.